The `session.start` hook and the `session.stop` event for mods both changed in Claude Code 2.1.335. Inside `session.start`, a mod can now call `on()`, so it can register hooks based on a fetch or an MCP call. The `session.stop` mod event gained `source` and `via`, which say who sent the Stop and how it arrived.